ZoomInfo's Claude connector runs deep research on accounts and contacts. The research combines ZoomInfo's market data with the user's own CRM (customer relationship management) and conversation history. According to ZoomInfo's Claude marketplace listing, this research is built for four uses: meeting prep, deal reviews, stakeholder mapping and relationship intelligence.